A developer at a furniture resale shop wants listings drafted from photos of used chairs and tables. Before writing any code, she wants to see how well Claude handles her pictures.

Claude's vision capability, which lets Claude analyze images, can be reached in three ways. On claude.ai, she can upload a photo as she would any file, or drag it straight into the chat window and drop it there. The Playground in the Claude Console, at platform.claude.com/playground, accepts images added directly to any **User** message block. The third route is an API request, in which each picture travels as an `image` content block.

For her trial, dropping a few chair photos into claude.ai or a Playground User message involves no programming. Once her shop's software has to send the photos itself, the API request is the route that fits.